**Q: Who gave the Code with Claude talk about Cursor's cloud agents?**

That was Alexi Robbins, Head of Engineering for Cursor's async agents. Robbins presented the session at Code with Claude in San Francisco under the title "Giving coding agents their own computers: how Cursor built cloud agents." The talk covers how Cursor gave each of its coding agents an isolated virtual machine (VM) of its own. With that setup, the agents can write code, spin up browsers, test their own changes and deliver merge-ready pull requests in parallel. The session page on claude.com offers a recording to watch.